# Who does what in a Message Batch: the worker or your code?

The Claude Message Batches API processes Messages requests asynchronously through a batch worker. Some duties belong to that worker and others stay with the developer.

| Duty | Owner |
| --- | --- |
| Throttling `web_search` calls | Worker |
| Retrying throttled searches | Worker |
| Continuing a paused turn | Your code |
| Making requests cache-friendly | Your code |
| Pacing submissions | Your code |

**Handled for you.** The worker throttles the `web_search` server tool for each organization, so a highly concurrent batch does not drain the organization's web-search rate limit. Throttled requests are retried by the batch itself, and no retry logic is needed for them. The trade-off is that very large web-search batches might finish later.

**Left to you: paused turns.** A result with `stop_reason: "pause_turn"` is incomplete. Send the paused assistant content back in a follow-up request, either batch or synchronous, exactly as in the `pause_turn` continuation pattern. If the request enabled Resumable Messages (beta), continue it in a later batch and include its resumption token with the paused content. Act promptly, because that token can expire soon after the batch ends.

**Left to you: cache odds.** Prompt cache hits in batches are best-effort, and your request design influences how likely they are. Put identical `cache_control` blocks, such as `{"type": "ephemeral"}` on the same shared text, in every request of the batch, and arrange the requests so they share as much cached content as possible. Keep requests flowing steadily as well, so cache entries don't expire at the end of their 5-minute lifetime.